# Code review: updating Compliance Settings on Claude Platform on AWS

**Submitted change.** A bash script enables the Compliance API through the beta Update Compliance Settings endpoint, `POST /v1/organizations/compliance_settings`, on Claude Platform on AWS.

```bash
curl https://aws-external-anthropic.$AWS_REGION.api.aws/v1/organizations/compliance_settings \
    -H 'Content-Type: application/json' \
    -H 'anthropic-version: 2026-10-21' \
    --aws-sigv4 "aws:amz:$AWS_REGION:aws-external-anthropic" \
    --user "$AWS_ACCESS_KEY_ID:$AWS_SECRET_ACCESS_KEY" \
    -H "x-amz-security-token: $AWS_SESSION_TOKEN" \
    -H "anthropic-workspace-id: $ANTHROPIC_AWS_WORKSPACE_ID" \
    -d '{
          "state": {
            "type": "enabled"
          }
        }'
```

**Signing: approved.** The request goes to the regional `aws-external-anthropic` host and is signed with SigV4, the AWS request-signing scheme, through `--aws-sigv4` and `--user`. The session token travels in `x-amz-security-token` and the workspace in `anthropic-workspace-id`.

**Headers: no change needed.** The author asked whether the call should carry `anthropic-beta`. That header, an array of AnthropicBeta values, is optional on this endpoint. So is `anthropic-version`, the string header that the script does send.

**Body: optional simplification.** The `state` parameter accepts a string shorthand in place of the object, so `-d '{"state": "enabled"}'` expresses the same desired state, and `"disabled"` works in the same way. Whichever form goes in, the response carries the canonical object form, such as `{"type": "enabled"}`. Any later parsing step has to read the `type` inside `state` and must not expect a bare string.

**Re-runs: approved.** The author worried that a second run would fail because the Compliance API is already on. It will not fail for that reason: a request that sets `state` to the value it already has succeeds, and the resource is left unchanged.